**Q: To test JWT expiry, I guess Anthropic's Claude Code TDD example generates a short-lived token and waits for it to lapse?**

No waiting is involved. The sample tests in Anthropic's guide "Scaling agentic coding across your organization" encode a token whose `exp` claim is already one hour in the past, then expect verification to report it invalid:

```python
payload = {
    'user_id': 1,
    'type': 'access',
    'exp': datetime.utcnow() - timedelta(hours=1)
}
expired_token = jwt.encode(payload, "test_secret", algorithm="HS256")
result = auth_system.verify_token(expired_token)
assert result['valid'] == False
assert result['error'] == 'Token expired'
```

A separate test checks a freshly generated access token by decoding it and asserting its `user_id`, `type` and `exp` claims:

```python
decoded = jwt.decode(token, "test_secret", algorithms=["HS256"])
assert decoded['user_id'] == user_id
assert decoded['type'] == 'access'
assert 'exp' in decoded
```